`anthropic-ratelimit-input-tokens-remaining` is a Claude API response header that reports how many input tokens are left before rate limiting, rounded to the nearest thousand. Two companion headers complete the picture for input. `anthropic-ratelimit-input-tokens-limit` states the most input tokens allowed within any rate limit period, and `anthropic-ratelimit-input-tokens-reset` gives the RFC 3339 time at which the input token rate limit is fully replenished.